User feedback settings, Cowork for Enterprise, and visual and interactive content controls are three admin controls in Claude Enterprise. User feedback settings determine whether user feedback is shared with Anthropic. Cowork for Enterprise covers enabling and configuring Cowork mode, Claude's desktop agent mode, for the organization. Visual and interactive content controls govern the features that generate visual content.